**My manager wants our Claude Managed Agents prototype moved onto Bedrock's runtime endpoint. It also uses programmatic tool calling. Feasible as is?**

Not as it stands. Amazon Bedrock's `bedrock-runtime` endpoint, which exposes Claude through the `InvokeModel` and `Converse` APIs, does not support Claude Managed Agents. Programmatic tool calling is unsupported as well, and so are the two other pieces of agent infrastructure, Agent Skills and the MCP connector. All four are absent from this endpoint, so both features that your prototype depends on would be unavailable after the move.

The endpoint does support the Messages API and tool use, including the Bash, Computer use, Memory and Text editor tools. Tell your manager that any part built on Managed Agents, Skills, the MCP connector or programmatic tool calling can't run there.